**Comparing the tool groups of the Chariot plugin for Claude**

The Chariot plugin, found in the Claude marketplace at claude.com/marketplace/plugins/chariot, lets a nonprofit run its gift processing from Claude, including its DAF donations and its deposits. The tools on its listing can be sorted by name into three groups.

| Group | Tools on the listing |
|---|---|
| Donations, deposits and payments | `create_donation`, `get_donation`, `delete_donation`, `count_donations`, `get_deposit`, `get_invoice`, `create_payment_source`, `get_dafpay_components` |
| Properties and policies | `create_property`, `assign_property`, `delete_property`, `create_enum_option`, `bulk_create_enum_options`, `delete_enum_option`, `add_policy_section`, `add_policy_clause`, `delete_policy` |
| Exports, uploads and filters | `create_export`, `get_export`, `get_export_download_url`, `create_asset_upload_url`, `finalize_upload`, `create_filter_view`, `delete_filter_view` |

The first group has eight tools. Four of them name donations, with the verbs create, get, delete and count. The other four name a deposit, an invoice, a payment source and "dafpay" components.

Nine tools make up the second group, the largest of the three. Properties have three (create, assign and delete), enum options have three (create, bulk create and delete), and policies have three (add a section, add a clause and delete a policy). The only name with the prefix `bulk_` is `bulk_create_enum_options`.

Seven tools form the third group: three for exports, two for uploads and two for filter views.

Each group contains at least one tool whose name begins with `delete_`. These are `delete_donation` in the first group, `delete_property`, `delete_enum_option` and `delete_policy` in the second, and `delete_filter_view` in the third.